**SEP-1303: any new error types or formats to implement?**

None. This Model Context Protocol proposal, created on 2025-08-05 and now Final, keeps every existing MCP error type and format. Tools still have two reporting mechanisms. Protocol Errors are standard JSON-RPC errors for issues like unknown tools and server errors. Tool Execution Errors are tool results with `isError: true`, used for API failures, input validation errors and business logic errors. What the proposal settled is that tool argument validation failures belong to the second mechanism, which it says improves behavior without breaking existing implementations. Because a Final SEP is preserved as a record of the accepted design, the current MCP specification and changelog are the place for authoritative requirements.